At a veterinary records startup, the finance lead is asked a simple question before launch: how does the company pay Anthropic? It has never topped up a credit balance, and Anthropic sends it invoices for its Claude API usage. The developer wants to know whether that changes anything for the appointment-notes app that clinics will pay for with their own accounts.

It does. Claude Platform calls this arrangement invoiced billing: Anthropic invoices the organization for its API usage, and the organization doesn't buy prepaid credits. The distinction matters for Linked billing, the OAuth app feature in beta on the Claude API in which customers link their organizations to your app and are billed for its requests. An invoiced organization's app still starts in testing, but it skips Anthropic's review when published. Linked billing is part of Claude Platform OAuth, a Beta Service that might not be suitable for production use.